**`downloads.claude.ai`**

`downloads.claude.ai` is a host that Claude Desktop requires in a third-party inference deployment, whatever configuration the administrator has built. It has to be reachable through the perimeter firewall, alongside the other hosts that vary with the configuration. One exception applies: devices that were installed with the offline installer variant of Claude Desktop don't require this host.